**Atlar connector: analytics and forecasting tools**

The Atlar connector for Claude, which lets Claude query live data from the Atlar treasury platform, has three analytics tools and two forecasting tools. Its Claude marketplace listing names them as follows:

```
analytics_describe_dataset
analytics_raw_data
analytics_statistics
cashflow_forecast
forecast
```

The first three share the `analytics_` prefix. The last two are separate tools, although both names contain the word "forecast." Cash flows and forecasts are among the kinds of data that the listing says Claude can query.